# Exercise set: noticing and inspecting changes with `ant apply`

These exercises concern `ant apply`, the `ant` CLI command (1.30.0 or later) that keeps Claude API resources in sync with files and records its results in the lockfile `claude-lock.json`.

**1. Name the fields of one entry in the lockfile's `resources` map.**
Each entry, keyed by the file's path, has `kind`, `id`, `version`, `hash` and `stamp`. Beside `resources`, the file has a top-level `version` and an `origin` object with `base_url`, `organization_id` and `workspace_id`.

**2. You rewrite the description in `environments/cloud.yaml`. Which field reveals the edit?**
The `hash`. It is a fingerprint of what `ant apply` last sent, which lets a later run tell that the file has changed.

**3. A colleague modifies an agent without touching the repository. What is compared?**
The agent's recorded version is checked against its current version. Skills are handled the same way.

**4. The colleague modifies a memory store instead. What now?**
For any kind other than an agent or skill, the command compares the `updated_at` timestamp that was recorded in `stamp`.

**5. You are at the prompt `Apply these changes? (y)es / (n)o / (d)etails` and want more than one line per file.**
Answer `d`. Updates appear as field-by-field diffs, and new resources appear with their fields. This prompt is what an interactive terminal shows after the plan, which also lists the credentials, host, organization and workspace.

**6. You want the same detail and have no intention of applying.**
Add `--dry-run`. The detailed plan is printed, the command exits, and nothing is changed.

**7. Where do you find the `agent_...` value for starting a session?**
It is the `id` of that agent's lockfile entry.